`ANTHROPIC_OPEN_TELEMETRY=false` is one of three things to rule out when the Anthropic SDK emits no OpenTelemetry spans. The second is timing: the tracer provider, which creates spans and passes them to your exporter, must be registered before the first call. The third is installation. Tracing setup begins by installing or upgrading to the latest SDK version, which in Python is:

```bash
pip install --upgrade anthropic
```